An amateur researcher has tracked down century-old engineering papers that probably explain why a piece of infrastructure was built the way it was, but the writing is too dense to search by eye. Evan Dreyer, organizer of the Tahoe Lead Removal Project, had that problem with Bell Systems technical papers from the 1920s. He called them extremely long and complex, with language that "isn't intuitive to modern readers," and said he was "essentially looking for a needle in a haystack." Anthropic's case study reports that the project used Claude to process those papers. Claude extracted information about cable design, the choice of materials and the original environmental considerations, which helped the group understand the origins of the lead cables in Lake Tahoe.